"So will it email my tenants on its own?" asks Hannah, who manages rental flats and is setting up an agent to answer repair requests. She wants to know exactly where the line sits.

In Anthropic's launch-your-agent skill for Claude Managed Agents, the rule under Q4, the outputs question, is that v0, the first version, never sends, posts, merges or deletes in external systems. Drafting is the deliverable. The send button stays human, or is gated by the `always_ask` permission policy, until the founder trusts the agent.

The skill tells Claude to state the actual guardrail and not just say "it can't email". The guide's wording is "the agent drafts; sending is wired later through a connector with an ask-before-send gate". Elsewhere the guide calls draft-only a standing recommendation: a founder who explicitly wants a write-action in v0 gets it wired with a gate.